**How many API round trips does one tool-based, cited RAG answer take in the Python SDK?**

Two `client.messages.create` calls. The first Messages API call sends the user's question along with your search tool definition. The second resends the same `messages` list after two additions: Claude's assistant turn, then a user message with a `tool_result` containing your `search_result` blocks. Below, `client` is an `Anthropic()` instance, `knowledge_base_tool` is your tool definition, `tool_use` is the tool call found in `response.content`, and `hits` is your list of search result blocks.

```python
from anthropic.types import ToolResultBlockParam

response = client.messages.create(
    model="claude-opus-5",
    max_tokens=1024,
    tools=[knowledge_base_tool],
    messages=messages,
)

messages.append({"role": "assistant", "content": response.content})
messages.append({
    "role": "user",
    "content": [ToolResultBlockParam(
        type="tool_result", tool_use_id=tool_use.id, content=hits,
    )],
})

final_response = client.messages.create(
    model="claude-opus-5",
    max_tokens=1024,
    messages=messages,
)
```